Entry and exit criteria in the Modernization Brief, written by the code-modernization plugin's `modernize-brief` command, are checkable conditions and never states. "All P0 rules in Phase 1 proven equivalent" is a criterion, whereas "P0 rules proven" is a claim; P0 rules are those the system's core purpose depends on or that are costly if wrong. The build commands treat criteria as binding. They may tick a box or add a note but never reword a criterion, and a proposed change goes on a `Proposed revision:` line. The approver steers execution by editing the file: an edited criterion is honored, and a chat message is not.